Farah, a freelance web developer, wants a client's pull request reviews to use three things: notes in the project's `.claude/` folder, guidance from a plugin she installed, and a shared guide that she symlinked into the repository.

Claude Code's Code Review can include a skill in the root `REVIEW.md`, its review instructions file, only from a path of the form `.claude/skills/<folder>/SKILL.md`. Other files under `.claude/`, along with bundled, personal, or plugin skills, can't be included directly. Farah copies the notes and the plugin skill's guidance into a file beside `REVIEW.md` and includes it:

```markdown
@review-frontend.md
```

The symlinked guide is a skill at a valid path, but `SKILL.md` must be committed as a regular text file. Where the file or any folder in its path is a symbolic link, she replaces the link with a copy. Both kinds of include require a protected branch.